**Worked example: reporting a faster sales proposal**

Anthropic's Enterprise AI Transformation Guide offers an illustration for communicating AI results: a sales team uses AI to cut proposal turnaround from 5 days to 2 hours. The steps below apply the guide's measurement and communication advice to that case.

**Record the financial value.** The guide's return-on-investment (ROI) framework, which is meant to reach past simple cost savings, has a financial side with two parts. One is hard savings, from reduced headcount needs, vendor costs or operational expenses. The other is productivity gains, measured in time saved and output increased. The shorter turnaround fits under time saved.

**Tell the story.** Because numbers alone rarely inspire action, in the guide's view, the figure should not travel by itself. Its instruction for this example is "don't just report the metric–share the story."

**Send it through "wins reporting."** This is the guide's name for regular reporting that keeps results visible during scaling. The proposal result could appear in the monthly executive update, which should highlight breakthrough applications, adoption metrics and ROI calculations that justify continued investment. It could also go into internal channels such as Slack channels, newsletters and all-hands segments, where employees see peers achieving results. The guide reasons that social proof drives adoption faster than top-down mandates.

**Ask the users.** The metric does not reveal what the sales team finds frustrating. The guide recommends feedback loops that gather qualitative insight beside the quantitative data, including quarterly surveys on what works, what frustrates and which capabilities users wish existed. The answers show where to double down and what to correct before an approach becomes an enterprise-wide problem.